Prompts and completions are processed on Azure infrastructure when a Claude deployment in Microsoft Foundry is configured with the hosting option "Hosted on Azure". Anthropic is the party doing that processing. If Anthropic's safety systems flag content for Anthropic's review, that material counts as retained content, and Anthropic keeps retained content on Azure infrastructure for deployments of this kind.